Which files can Anthropic's roles erase for good in an Amazon S3 bucket that serves as customer-owned storage for the Enterprise Frontier Safeguards (EFS) beta? Object versions under `media/` can be erased by the media-erasure role. Transcripts, Safety Cases, summaries, and Safety Notices can be erased as well, while your team's responses cannot; that permission, with its limit, belongs to the transcripts and review roles.